Fade-and-slide-up entrances on every section and hover transitions on each card make a page read as AI-generated. One orchestrated moment works better than effects scattered around, whether it is a single reveal or one page-load sequence, and any motion the user has not triggered should be sparing and serve only to draw attention. Animation that responds to someone opening, expanding or confirming something is welcome, provided it shows what changed. These judgments on motion are those of the frontend-design skill in the GitHub repository anthropics/claude-plugins-official.